Fixing a denial from Claude Code's auto mode classifier often means adding an `allow` rule or an entry in `autoMode.environment`, the setting that lists infrastructure you trust. Neither requires editing a file by hand in the CLI, provided auto mode is available to your session: run `/permissions` and select the **Auto mode** tab, whose changes are written to `~/.claude/settings.json`. Desktop app users lack this tab, and in a local, WSL, or SSH session they edit the `autoMode` block in that file where the session runs.